In some cases no administrator approval can turn on triage, search, or free/busy lookups in Claude for Outlook, because the limit is the Outlook client itself. The remedy is Outlook on the web or an update to a current Microsoft 365 subscription version. Meanwhile, "Continue without mailbox access" keeps reading and drafting on the open email available, except where the organization requires a sensitivity label check. The setup screen reports this case as "This Outlook client doesn't support Microsoft Graph sign-in".